The slides for a sales deck look finished, but the review that judges them against the team's goal hasn't begun. The developer of the presentation tool suspects a bug, until the events show that the agent is still fetching chart data for an appendix.

This is the expected behaviour in a Claude Managed Agents session with async tools. An outcome evaluation waits until no script is open or a stop ends the turn. Scripts are what the agent starts to make tool calls while it keeps working, and one open script is enough to hold the evaluation back.

When an evaluation seems late, look for open scripts and answer any of their calls that wait on your client. Timing also matters when setting the outcome: a `user.define_outcome` sent while the session is at `requires_action` gets a 400.